Permission policies belong to the tool settings that `sessions.update()` can alter on an existing session in Claude Managed Agents (beta). The session must be `idle`, and the new policy travels inside a complete replacement `agent.tools` array that lists every tool the session should keep. The array also retains the toolset's `default_config` and `configs` and each custom tool's `permission_policy`. The result is a session-local override: it affects that one session and does not propagate back to the agent object.